Priya maintains a monorepo and keeps losing track of which model her Claude Code session uses and which folder it is in. She had taped a sticky note to her monitor as a reminder.

Claude Code's status line, a customizable bar at the bottom of the interface, replaces the note. Claude Code runs a shell script she configures, sends it JSON session data on stdin, and shows whatever the script prints to stdout. Her script reads the input and echoes a line:

```bash
#!/bin/bash
input=$(cat)
MODEL=$(echo "$input" | jq -r '.model.display_name')
DIR=$(echo "$input" | jq -r '.workspace.current_dir')
echo "[$MODEL] ${DIR##*/}"
```

She saves it as `~/.claude/statusline.sh`, runs `chmod +x ~/.claude/statusline.sh`, and adds a `statusLine` entry to `~/.claude/settings.json` with `type` set to `"command"` and `command` pointing at that path. The `jq` JSON parser may need installing first.